A product manager at a subscription business wants a report on customers who leave. Two teams have given her different meanings for the same term, and she does not know which datasets she should build on.

Two example prompts in the Claude marketplace listing for the Informatica plugin address this. The glossary prompt reads: "What does 'active subscriber' mean in our business glossary, and which datasets implement it?" The safe-usage prompt reads: "I want to build a churn report. Which certified datasets should I use and what usage restrictions apply?"

The plugin finds glossary terms and policies across the enterprise catalog of Informatica Intelligent Data Management Cloud (IDMC), and its safe-usage guidance is grounded in catalog metadata before any data is queried. To use it, her company needs an Informatica IDMC tenant and the Informatica Catalog Discovery connector.